The finance lead at a podcast-summarizing startup asks the engineering team for a plan to cut its Claude API spend, and the team's first draft jumps straight to a two-model design. Anthropic recommends trying cost levers on Claude Platform in a set order, and multimodel designs sit near the end:

1. Prompt caching
2. The 1-hour cache duration
3. Input trimming
4. Tool search
5. Data files through code execution
6. The Batch API
7. A prompt audit against the current model
8. Upgrading the model
9. Lower effort
10. Re-running failures
11. Asking for shorter answers
12. Raising `max_tokens`
13. The advisor
14. The orchestrator
15. Fast mode

The team should work down this list, recording cost per task beside an outcome score on tasks pulled from production logs, because Anthropic's measured savings drift as models and prices change.